**Walking every attachment of a Bundle in Python**

An admin who wants each channel and workspace attachment of a Claude Tag Bundle (a named set of access) doesn't need to handle paging by hand in Python. The raw response puts items in `data` and signals continuation in `next_page`, but a `for` loop requests more pages as needed:

```python
import anthropic

client = anthropic.Anthropic()

for target in client.beta.organization.claude_tag.bundles.targets.list(
    "capp_011CZkZjLP1cWxj5EtMmdgbq"
):
    print(target.id, target.type)
```

The argument is the Bundle's ID. The method, `bundles.targets.list`, belongs to the beta Claude Tag API for Claude Enterprise organizations.